**Q: What can an app actually call with Zoom's classic mail read scopes?**

Sixteen APIs, and the set is identical for `mail:read` (the user's own mailbox) and `mail:read:admin` (all mailboxes under the account, plus account-level settings). That is how the Zoom plugin's classic OAuth scopes reference in the anthropics/knowledge-work-plugins repository lists them.

Twelve come as list-and-get pairs for six kinds of object: emails, email threads, draft emails, labels, email filters and mailbox delegates. The remaining four are:

- Get the specified attachment for an email
- Get the mailbox profile
- Get mailbox vacation response setting
- List history of events for mailbox